**Design note: should our Claude connector ask for a region before it connects?**

*Context.* We want sign-up from our connector, the feature in which Claude shows a dialog box offering **Continue with Claude** to people who add a listed connector. Signing in with Claude is a Beta Service, so its behavior can change. The current proposal is a region picker that Claude displays before connecting.

*Cost of the form.* Any form that the connector displays in Claude before it connects suppresses the dialog box. A region picker does it, and so does a server URL field or another required field. The same form can also leave the connector missing from our OAuth app's settings in the Claude Console, or listed without a test button.

*Other listing constraints.* The connector can also be missing or untestable in these cases:

- The listing is unpublished, isn't **Verified**, or has more than one server address.
- Its **Authentication requirement** is anything other than **Always required**.
- The Claude account lacks either Console Admin or a role that manages the listing.

*Paths without the dialog box even if we drop the form.* These include adding our server as a custom connector, clicking a button that reads **Reconnect** or **Re-authorize** (after a failed connection, for example), and using Claude for iOS or Claude for Android. A plugin, meaning a bundle of connectors and tools, that carries our connector among others shows no dialog box when added, though it can appear later in the plugin's setup.

*Decision.* We drop the form and test the connector. If the Console shows **Include your connectors** when we publish the app, we can select up to 10 tested connectors whose servers use the app's client ID. Anthropic can then enable the dialog box upon approving the app, so we include ours only if our sign-in button can go public once the app is **Active**.